**Decision guide: choices to settle before using Google Cloud KMS for Claude CMEK**

CMEK stands for customer-managed encryption keys. With Google Cloud KMS, you create the key, let Anthropic access it, and then use it in Claude. Several choices shape the work.

**Which product will use the key?** On Claude Platform, an Organization Admin handles the setup. On Claude Enterprise, the job belongs to an Owner or the Primary Owner, who should first learn which features CMEK disables or alters. Claude Models on Google Cloud (Anthropic managed) inherits the Claude Platform requirements, except that `roles/claude.admin` replaces Organization Admin and you reach the Claude Console through Google Cloud.

**Should the workspace be new or existing?** On Claude Platform it must retain data in either case. Prefer a new one, because anything already stored stays under Anthropic's key.

**Where should the key live?** No Cloud KMS location is excluded. Pick `us-east5` or `us-central1` when the lowest latency matters.

**HSM or software protection?** Both can be created, and Anthropic's strong recommendation is HSM.

**Which tool should do the work?** The Google Cloud console suits a point-and-click setup. On its **Key management** page, select HSM as the protection level, Generated key as the key material, Symmetric encrypt/decrypt as the purpose, and Google symmetric key as the algorithm. The label `anthropic-org-<ORGANIZATION_UUID>` with the value `true`, built from your lowercase Anthropic organization ID, goes in through **Additional settings** and **Add label**. The gcloud CLI covers the same steps with commands. To delegate the setup, give Claude Code the prompt `/claude-api help me configure a customer-managed encryption key with Google Cloud KMS`.